When an application streaming from Zoom needs to learn that a participant joined or left, or that sharing started or stopped, those notifications come over the control connection. That same connection validates the signature, establishes the session, tells the client where the media server is, carries commands to start and stop streaming, and exchanges heartbeats. In the terms of the partner-built Zoom plugin in anthropics/knowledge-work-plugins, this is the Phase 1 signaling WebSocket, the control plane of Zoom RTMS.